An accountant with a four-person firm is weighing where to build a place for clients to sign in and follow their projects. Before committing, she wants to know whether people make that kind of software on the platform she is considering and how widely it is used.

Bubble's listing in the Claude marketplace speaks to both questions. According to the listing, founders and teams build SaaS products, marketplaces, client portals and internal tools on Bubble, and more than 6 million builders use it. A client portal, which is what the accountant has in mind, is one of the four kinds of app named. The figure and the list are Bubble's own claims. The same listing presents the Bubble MCP, in beta, which lets Claude build web and native mobile apps on Bubble.